A utility script in an Agent Skill is code that the author writes ahead of time and bundles with the Skill's instructions. It is worth providing even for a job that Claude could code on its own, for four reasons:

- Reliability: it is more reliable than generated code.
- Tokens: the code does not have to be included in context.
- Time: no code generation is required.
- Consistency: behavior stays consistent across uses of the Skill.